Harness Loop by Thinh Le is a plugin in the Claude plugin marketplace. Its listing calls it "a portable process for AI coding agents" and names five stages in order: UI design, technical design, write, review and verify. The package contains five stage skills, one for each step of the loop, together with five role agents, each of which owns one of those stages.